**Q: A colleague built a plugin in her personal marketplace. I tried to push a fixed version with our Claude Enterprise admin key and got a 403. Am I missing a scope?**

Adding a scope would not help. A plugin whose `owner.type` is `user` lives in one member's personal marketplace, and for such plugins the Plugins API returns `403` both for uploading versions and for choosing the served version (the version members receive).

The API still lets you read the plugin's details and download its files. You can also delete it if its marketplace source is `manual`.

Access to the plugin is governed by its shares, which are read-only in the API at `GET /v1/organizations/plugins/{plugin_id}/shares`. Only your colleague can manage those shares and choose the served version, and she does both in claude.ai.